**Tracking enforcement on user profiles from C#**

Enforcement support for user profiles came to the Anthropic C# SDK in two releases. Events about enforcement arrived on 2026-10-20 in 12.60.0, together with organization webhook endpoints. The status, actions and filter for enforcement followed on 2026-10-21 in 13.1.0. The feature underneath them, User Profiles, had reached general availability just before, in 12.59.0 on 2026-10-20.